**Expected result of the Claude Code effort comparison**

The Claude Code effort comparison runs one simple CSV-to-JSON prompt on one model at low, default and max effort, in three separate sessions. Its expected result has two parts. The token counts reported by `/usage` should rise from the low run through the default run to the max run. All three folders should nonetheless end up holding a working converter, `csv_to_json.py`.